**Questions and answers on using offline evals for an analytics agent**

The answers reflect what Anthropic's data team wrote on June 3, 2026 about its Claude-based analytics agent, in "How Anthropic enables self-service data analytics with Claude".

*What does an offline eval consist of?*
It is a simple pair of a question and its answer. The team presents offline evals as one way to address a pattern it commonly sees, where data teams build elaborate analytic environments with no process for understanding their agents' accuracy.

*Does a good offline score show how the live agent performs?*
It does not. The team compares offline evals to offline testing of an ML model: they leave the performance of online agents unknown, while giving a good sense of whether critical gaps are present.

*How many evals does a topic need?*
The right number varies with the complexity of the business area and of the data model beneath it. The team suggests watching how well offline accuracy predicts online accuracy and calibrating from that. It found diminishing returns beyond a few dozen evals for a topic such as "growth", and it reports that this ceiling falls with each new model generation.

*How does Anthropic use the scores at launch?*
They serve as a per-domain gate. Until a domain owner's slice of the eval set clears a threshold, that owner cannot announce the agent to their stakeholders. The threshold the team initially used was ~90%.

*What is the gate meant to accomplish?*
It forces fixes to the reference docs, the per-domain descriptions of tables and gotchas that the agent consults, before users see the failures.